When his OAuth server turns Claude away, Samuel writes a friendly explanation into the error response, hoping the sales staff in Slack will read why. He develops tools for an equipment rental firm, and nobody has ever seen his messages.

They never will. With a Claude Tag authorization server connection, Claude reads only the `error` code of a refusal and never shows `error_description` to anyone. Samuel should log the reason on his own server, where he can look it up when a colleague reports a failure.

To refuse a grant, his token endpoint returns a standard OAuth 2.0 error response, such as status `400` with this body:

```json
{"error": "invalid_grant"}
```

Any non-`2xx` status counts as a refusal, so other error statuses from the endpoint also deny Claude the access token.